**Finding an inference profile ID for Claude on Amazon Bedrock**

If you want AWS to route your Claude requests to a region where the model is hosted, you need an inference profile ID, and the main model catalog page in the AWS Bedrock console is not the place to get it. That page gives the model ID. Open the console's "Cross-region inference" page instead, locate the profile for your chosen Claude model, and copy its ID from there.